At a 25 percent rollout, the requests and files that aren't sampled proceed uninspected in Claude Enterprise's Inference hooks, even with **Block the request** chosen for failure handling. The roll happens once per request and covers its whole conversation turn, which is why your AI security server may see only some turns of a conversation. The percentage comes from **Requests inspected (%)** under **Rollout**, where 0 disables inspection and 100 inspects all of the traffic.